Anthropic's web fetch tool handled two kinds of material at its beta release on September 10, 2025: webpages and PDF documents. For either kind, the tool allowed Claude to retrieve the full content of a specified page or document. A developer on the Claude Platform could, for example, specify a research paper in PDF form and have Claude pull in its complete content through web fetch.